**No more pasting API reference into the chat**

Diego is building a customer support bot that calls Claude. He keeps several browser tabs of reference pages open and copies snippets into Claude Code whenever he needs a request written.

The `/claude-api` skill replaces that habit. It is a bundled skill, meaning a prompt-based set of instructions that is included with Claude Code. It loads Claude API and Managed Agents reference material for the project's language. Claude also activates it automatically when the code imports `anthropic` or `@anthropic-ai/sdk`, so Diego's project can trigger it without a command.

The skill has workflows too. To start one, he types a subcommand after the skill name at the Claude Code prompt:

```text
/claude-api migrate
```

That subcommand updates existing Claude API code to a newer model. The available subcommands depend on the Claude Code version, and `migrate` predates v2.1.221.